**Which imports do I need to define a tool for the Managed Agents tool runner? I tried handing it the JSON schema object from my agent definition.**

The JSON schema belongs on the agent. For the session tool runner in the Claude TypeScript SDK, build the implementation with `betaZodTool`, which takes `name`, `description`, `inputSchema` and `run`:

```typescript
import { betaZodTool } from "@anthropic-ai/sdk/helpers/beta/zod";
import { z } from "zod/v4";

const runTests = betaZodTool({
  name: "run_tests",
  description: "Run the test suite",
  inputSchema: z.object({ test_path: z.string() }),
  run: async () => "All 42 tests passed.",
});
```

Note that `z` comes from `zod/v4`. The `inputSchema` is a Zod object, and `run` is an async function that returns the result. Set `name` to the name of the custom tool declared on the agent, `run_tests` in this case. Then pass the tool in the `tools` array of `client.beta.sessions.events.toolRunner`.